Beyond 30-50 tool definitions in the system prompt, tool choice tends to degrade, according to Anthropic's October 22, 2026 guidance on single agent loops. Anthropic's remedy is to organize tools around what the user intends to do instead of mirroring each API, and it also advises tool search with deferred loading. The advice concerns the component a team should choose when the agent must act, fetch live data from a system, or produce output in a fixed shape: MCP tools.